What does the agent do once its cron schedule opens a new session? It acts on an event supplied ahead of time, when the Claude Managed Agents scheduled deployment (beta) was defined. That can be a `user.define_outcome` or a `user.message`, and a deployment with neither does not meet the requirement of one or more initial events. Developers using `ant apply` supply the message as the text that follows the frontmatter in their deployment file.